**Cloud or self-hosted: what do these two words mean for Managed Agents sandboxes?**

They describe where the sandbox runs. In Claude Managed Agents, currently in beta, an environment is the configuration of the sandbox that your agent works in. When the environment's `config` has `type: cloud`, you are configuring a cloud sandbox, with options such as preinstalled packages and outbound network rules. Self-hosted sandboxes are the other route: you pick them when the sandboxes should run on infrastructure that you operate. A cloud environment is declared like this in the Python SDK:

```python
environment = client.beta.environments.create(
    name="report-builder",
    config={
        "type": "cloud",
        "networking": {"type": "limited"},
    },
)
```